**Programmatic tool calling inherits container retention**

Programmatic tool calling is used through `/v1/messages` with the `code_execution` tool and is built on code execution containers. Its data is retained for up to 30 days. In the Claude Messages API it is ineligible for HIPAA readiness and for both forms of zero data retention, Legacy ZDR and Enterprise Frontier Safeguards ZDR (beta). Under a ZDR arrangement the API shouldn't be relied on to block it, and the data that it handles follows the feature's own retention policy.